Priya, a backend developer, found a bug in one of the Model Context Protocol (MCP) SDKs and fixed it with help from a coding agent. She hesitates before opening the pull request because she worries that the project might reject anything an AI touched.

The MCP project's AI Contribution Policy answers her worry. It welcomes and encourages AI tools, and it notes that AI assistance has improved many valuable contributions in code generation, bug fixes and feature evolution. The condition is openness: any kind of AI assistance must be disclosed, including help from agents such as Claude Code or Codex. Trivial changes, like spacing or typo fixes, are exempt. A bug fix is more than a trivial change, so Priya opens the pull request and discloses that an agent helped and how much it did.